**Questions and Answers: MCP Server Code in anthropics/healthcare**

These answers cover where MCP (Model Context Protocol) server code sits in Anthropic's `anthropics/healthcare` GitHub repository, which holds the Claude for Healthcare plugin.

*Where is the FHIR connector?*
It is under `plugins/healthcare/servers/`. The connector ships bundled inside the healthcare plugin and is not part of the repository's top-level `servers/` directory.

*What is the top-level `servers/` directory for, then?*
Its purpose is to hold source code for MCP servers that the customer hosts. These are standalone deployables intended for data that stays inside the customer's network and never leaves it, with clearinghouse 835s and eligibility given as examples.

*Can a server be taken from that directory now?*
No. The directory's README states that nothing is there yet, and it points readers to the bundled FHIR connector's location inside the plugin.

*Which convention do packages in `servers/` follow?*
They follow the `modelcontextprotocol/servers` convention.

*How is such a package run?*
Under that convention, a package in `servers/` is runnable through `npx` or `uvx`.

*How does a plugin refer to one of these packages?*
The reference goes in the plugin's `.mcp.json` file, where the package is referenced by `command`.